Zero data retention (ZDR) eligibility for cache diagnostics on Claude Platform is qualified, and restrictions apply to Covered Models. HIPAA eligibility does not extend to the feature. These terms cover calls to `/v1/messages` that include `diagnostics`, the object that asks the API to compare a request with an earlier one. For this feature Anthropic does not store the raw text of prompts or of Claude's outputs. It does briefly retain a fingerprint so that the next request can be compared.